**Our workload is pretty routine. I've been bracing for a dozen eval runs before a Claude cost search finds anything. Is it really that long?**

It was much shorter in the measured ordinary-workload case. Replaying the model × effort walk there, where each cell is a model tier at an effort level, reaches the eventual winner in two cells. The entry cell, the highest cost-plausible new-generation tier at low effort, passes the quality floor. The walk steps down, and the tier below also passes at low effort, which makes it the eventual winner. That second pass depends on a clean prompt, because the same cell failed while old prompt cruft survived. The walk then probes one tier further down. Your own eval may take a different path.